The Holiday 2026 usage promotion, which halves how much usage counts toward Claude plan limits, applies everywhere a plan's limits apply. That includes Claude on web, desktop and mobile, and Claude Code. It doesn't apply to the API, to usage credits or to other credits. Claude or Claude Code used through Amazon Bedrock, Claude Platform on AWS, Google Cloud or Microsoft Foundry falls outside it as well.